Greg's organization needs HIPAA in Claude Enterprise, and he is scheduling the move of Claude Desktop off its cloud provider. He planned to let staff sign in first and finish the HIPAA setup the following week. He has also promised users that their custom add-ons will follow them.

Both plans need to change. An organization that needs HIPAA should be made HIPAA-ready before users first sign in to Claude Enterprise. Once it is, the migration brings over less than it does elsewhere: no skills, no local MCP servers, no extensions, no plugins, and no plugin marketplaces. The import screen is also thinner. In **Settings > Privacy > Import**, users of a HIPAA-ready organization see neither instructions nor **Notes from Cowork** to add, so Greg's instructions to staff shouldn't send them looking for those items.